**A pairing session on refresh tokens in Linked billing**

Two engineers are going over an app that uses Linked billing, part of the Claude Platform OAuth beta. In it, a connection joins a customer's Claude organization to a user profile in the app's organization.

**Mira:** Some customers have a refresh token in our store and some don't. Why?

**Tomas:** A connection gets one only when the customer approved `offline_access`. For the others, a new access token comes from another approval with the same `scope`, and we leave the connection in place.

**Mira:** We never unlink those?

**Tomas:** We do if an access token leaked. Approving again wouldn't revoke it, so we unlink beforehand.

**Mira:** Suppose the connection is active and has a refresh token.

**Tomas:** Then relinking means an unlink followed by a new approval. That holds even when we've lost the token, since the connection still has one. And if the profile already reads **Unlinked**, there's nothing left to unlink, so we only ask for approval.

**Mira:** What calls for that full relink?

**Tomas:** The refresh token lasts 1 year, so nearing expiry is one trigger. Losing it or leaking it is another, and so is losing the response to the code exchange. It's also needed if we change the operator service account, which our back end acts as, and we use that customer's OAuth tokens.

**Mira:** Last week a refresh came back with `invalid_grant`. Should I have relinked on the spot?

**Tomas:** Two checks come earlier. Rule out a suspension, and rule out a cause on our side. The same goes for any failed refresh that made us stop refreshing someone. Once both are excluded, we link the customer again.